A finance director is preparing for a meeting on accounting policy and needs the complete menu of ways TRES Finance can cost the company's crypto disposals.

TRES Finance offers six cost basis strategies: `FIFO`, `LIFO`, `AVG`, `MAX_GAINS`, `MAX_LOSSES` and `FIFO_IMPAIRMENT`. These are the values of the `CostBasisStrategy` enum used when a strategy is set.

The tres-cost-basis skill in the TRES Finance plugin for Claude Code explains them briefly. `FIFO` disposes of the earliest acquired lots first and `LIFO` the most recent. `AVG` uses the weighted average cost across all lots. `MAX_GAINS` disposes of the lowest-cost lots first, while `MAX_LOSSES` takes the highest-cost lots first. `FIFO_IMPAIRMENT` is FIFO with impairment accounting support.

The director can ask Claude "what is my cost basis strategy" to see which of the six is currently the default. If none is configured, the skill has Claude present all six and ask for a choice.